At a group meeting, a cell biologist named Noor announces that a new model passed four of her five test tasks, while the earlier one passed three. She proposes that the lab change its routine on the strength of that extra pass.

The key takeaway of "Run it twice", lesson 38 of the Claude Academy course AI Fluency for Scientists (beta), applies here. Before believing a change in any AI result, run the same test twice. A gain that is no bigger than the difference between those two runs is not a gain. If Noor's two runs with nothing changed already differ by one item, her one-item improvement is no bigger than that difference and does not count. In Claude, she makes the two runs in separate new chats with the same prompt, turning memory off for each chat if it is on.